Hackathon organizers provide teams with a shared coding advisor and want it responsive from the opening bell. Every team's request begins with the same system prompt, so a Python script can place that prompt in Claude's prompt cache just before teams arrive.

This is cache pre-warming with the Python SDK: `max_tokens=0` makes the Messages API write the cache at the `cache_control` breakpoint and return with no generated text.

```python
client = anthropic.Anthropic()

prewarm = client.messages.create(
    model="claude-opus-5-6",
    max_tokens=0,
    system=[
        {
            "type": "text",
            "text": "You are an expert software engineer...",
            "cache_control": {"type": "ephemeral"},
        }
    ],
    messages=[{"role": "user", "content": "warmup"}],
)
print(prewarm.stop_reason)  # "max_tokens"
print(prewarm.content)  # []
```

The breakpoint sits on the system block, not on `"warmup"`, which is only a placeholder and gets no answer. The full system prompt must reach the model's minimum cacheable token count. A cache write is charged if the prefix is not cached yet, and the default entry has a 5-minute lifetime.